**Q: My Agent SDK app assumed that read-only Bash commands never need permission. Some of them now do. Same in our Claude Code GitHub Actions workflow. What's the rule?**

The rule depends on shell syntax. Claude Code 2.1.347 (December 14, 2026) made a breaking change for Agent SDK apps and Claude Code GitHub Actions: read-only Bash commands that contain shell syntax, such as `$` or brackets, need either the app's permission or a `Bash` allow rule.

So being read-only is no longer sufficient once a command includes characters like those. You have two fixes: have your app grant permission for the command, or add a `Bash` allow rule that covers it. Review both your SDK app and your workflow, since the change applies to each.